**The `awsRegion` argument of `MantleClient`**

`awsRegion` is the named argument passed when constructing `MantleClient`, whose full name is `Anthropic\Bedrock\MantleClient`. In the Anthropic PHP SDK this class handles Amazon Bedrock (`bedrock-mantle`), and it is created with `new`. Its sibling `Anthropic\Bedrock\Client` serves a different purpose, namely `bedrock-runtime` and the `InvokeModel` API.

```php
use Anthropic\Bedrock\MantleClient;

$client = new MantleClient(awsRegion: $region);
```

Here `$region` holds the AWS Region that the application uses.